**Q: I manage a team that can't pause its roadmap for a cleanup quarter. What would I actually get back from the tech-debt skill in the Engineering plugin?**

The skill tells Claude to produce a prioritized list of technical debt items, with an estimated effort and a business justification for each item. It also asks for a phased remediation plan, meaning a plan that fixes the debt in stages, and it specifies that this plan can be done alongside feature work. That last condition fits a team that has to keep building features while it pays debt down. The tech-debt skill is part of Anthropic's Engineering plugin in the anthropics/knowledge-work-plugins repository, and these requirements appear under its "Output" heading.